Section 4, Legal Entitlement, of the Claude for Legal Individual Contributor License Agreement v2.2 has the Contributor represent that they are legally entitled to grant the license. Where an employer has rights to intellectual property that the Contributor creates and that includes the Contributions, one of three representations applies. The Contributor has received permission to make Contributions on the employer's behalf, the employer has waived such rights for Contributions to Anthropic, PBC, or the employer has executed a separate Corporate CLA (Contributor License Agreement) with Anthropic.